**Where session budgets run**

Session budgets are offered through Managed Agents and are in beta on every model. Three platforms support them: the Claude API, Claude Platform on AWS, and Claude Models on Google Cloud (Anthropic managed). The feature sets a hard dollar ceiling on one session's spend, and it requires the beta header `managed-agents-2026-04-01`. Beta status is the same on all three platforms.